**Timeline of the first `./agents/setup.sh` run in the Sentry autofix quickstart**

This sequence covers the first provisioning run of the Sentry autofix quickstart from `anthropics/claude-quickstarts`, which fixes Sentry issues with Claude Managed Agents.

**Before the run.** The machine needs `jq` and the `ant` CLI at version 1.34 or later, the first release in which `ant apply` manages vaults. The project also needs `@anthropic-ai/sdk` 0.125.0 or later. Checking `ant auth status` confirms which profile is active.

```bash
ant auth login
npm install
./agents/setup.sh
```

**Resources are applied.** The script runs `ant apply --yes agents/issue-fixer`. That creates or updates the agent, the environment and the vault, and writes their IDs into `claude-lock.json`, where the app looks them up. The lockfile also notes the organization and workspace, so an apply under a different profile is refused and no duplicate resources appear. The reason behind a `refusing to apply` message should be read before `--force` is considered.

**The vault is checked.** If it holds no credential for `https://mcp.sentry.dev/mcp`, the script starts the Sentry login, the same step as `npm run sentry-login`.

**The run pauses.** A URL is printed and the script waits for browser consent, so this first run needs a long timeout or the user's own terminal. The user approves the organization, leaving only **Inspect Issues & Events** and **Seer** checked. On a remote machine the redirect to `localhost:8976` does not load, and the user pastes that final URL into the terminal.

**The credential is stored and probed.** An `mcp_oauth` credential goes into the vault, the script tests it, and a `credential: validation status` line reports the outcome.